The deploy commands finished without errors, and the sales team is asking when the real-estate listing writer will be back. Its engineer has just returned self-hosted Claude Managed Agents to the release that ran before a bad upgrade, with the client applications stopped for the outage. She needs proof that the old release works before letting traffic in.

The check has a fixed order. First, she restarts any port-forward and any workers that she stopped. Next, she starts a new session and asks the agent to run a command. If the command runs, the rollback has passed, and she starts the clients again.

If the command doesn't run, or if an earlier rollback step failed, she troubleshoots the deployment and the clients stay stopped. Idle cleanup, the timed deletion of idle sessions' `/workspace` files, is turned back on later, under its own conditions.